An offer arrives from a sister company: a spare AWS account, now empty, where it once stored Claude safety data for its own Anthropic organization. The developer of a kitchen-remodeling estimator wants a home for a bucket with the same purpose and likes the shortcut.

For customer-owned storage, the Enterprise Frontier Safeguards (EFS) beta feature that keeps a workspace's Sealed Safety Data in a bucket in your own cloud account, Anthropic's recommendation for Amazon S3 has two parts. The account should be dedicated, holding only this bucket, and no other Anthropic organization should have used it for customer-owned storage. The spare account meets the first part and misses the second, so a new dedicated account fits the recommendation better. A dedicated account is recommended and not required: using an account that holds other buckets is also an option.